# Plugin marketplaces in a Claude Enterprise organization

A plugin marketplace is the container that Plugins live in. Some marketplaces belong to the organization, and others are the personal marketplaces of individual members. The Claude API exposes both kinds through List Plugin Marketplaces, `GET /v1/organizations/plugin_marketplaces`, which returns them with the most recently created first.

The endpoint belongs to the Plugins API, which only Claude Enterprise organizations can use. Claude Platform (Claude Console) organizations do not have it, and neither do organizations that have HIPAA readiness enabled.

Managing a marketplace's lifecycle happens elsewhere. People create a marketplace, connect it to a repository and delete it in claude.ai; the Plugins API performs none of those three actions.

Every marketplace has a `source` field that records how Plugins get into it. The value `manual` means that its Plugins are uploaded. The values `github`, `gitlab` and `public_git` mean that its Plugins are synchronized from the Git repository that the owner connected. A repository-synchronized marketplace takes no uploads at all, so uploaded Plugins live in `manual` marketplaces.

One `manual` marketplace has a special role. The library marketplace is owned by the organization and receives any upload that names no marketplace. It does not exist from the start: it comes into being the first time something is put in it, and List Plugin Marketplaces includes it only from that point. An organization that has never put anything in its library therefore sees no library marketplace in the response, even though its other marketplaces are listed.